**When I continue a `pause_turn` response, can I drop web search from `tools`? I assumed the searching was finished by then.**

Leave it in. A `pause_turn` stop reason tells you that the Claude API suspended its server-side tool loop mid-turn, and that doesn't guarantee every call has been executed. The paused content can close on a `server_tool_use` block, the record of a call to a tool Anthropic runs, whose tool is still waiting to run.

If the continuation request lacks that tool, the API answers with a validation error. Send the same tools as in the original request. For example, a request that began with `{"type": "web_search_20250305", "name": "web_search", "max_uses": 10}` should carry that definition again on each continuation.